Model-specific communication exceptions are cases where one Claude model departs from the concise, natural style that Claude's latest models share, and each one has its own prompt fix. Claude Opus 5 can give long user-facing responses by default, so ask it explicitly to be concise. Claude Fable 5.1 tends to post few progress updates in long tool-calling turns, so remove instructions that hold updates back and then request them. Claude Fable 5.2 sometimes updates rarely and might call its first tool unannounced, so ask for an opening line and for regular updates.